**Q: Our Claude conversations have a big cached prompt. If one gets refused and we retry on a different model, aren't we stuck paying to write that whole cache a second time?**

Fallback credit on Claude Platform exists to prevent that double charge. Prompt caching reuses a cached prompt prefix, and putting the prefix into the cache is billed as a cache write. When a refused request is retried on another model, fallback credit bills the retry as though the conversation had been on that second model from the start. The result is that you do not pay the prompt-cache write twice. The credit concerns one situation specifically: retrying a refused request on another model.